**Decision guide: exports or the live connector in Google Search Console by PaidSync.ai**

Site owners and SEOs (search engine optimization practitioners) who use Google Search Console by PaidSync.ai have a choice to make about how it reaches their data. The plugin, which is listed in the Claude marketplace and provides Google Search Console skills, offers two routes according to its listing.

**Route one: exports.** The plugin can work from your Search Console exports. If you already have exports and want to analyze them, this route fits.

**Route two: the connector.** The plugin can also work live through the PaidSync connector, which comes bundled with it. If you want to work live and not from exports, this is the route to take.

**A point to weigh before choosing the connector.** Its scope is wider than Search Console, because the listing says that it also manages ad accounts. The listing sets a condition on what the connector does: any change it makes is shown to you first and is made only after you approve it. The order is therefore display, then approval, then the change itself.

| Your situation | Route |
|---|---|
| You want to work from Search Console exports | Exports |
| You want to work live | Bundled PaidSync connector |
| You want ad accounts managed | Bundled PaidSync connector, with each change shown first and made only on your approval |